**Hi! The refresh response says `invalid_grant` with no reason. How do I work out what happened before bothering my customer?**

Stop refreshing that customer first. In Claude Platform OAuth Linked billing (beta), the response doesn't say which cause applies, so rule out two before linking anyone again:

1. **Suspension.** The customer's organization may be suspended. Ask Anthropic support or your account team, keep the refresh token, and don't unlink.
2. **A cause on your side.** If every customer's refresh got `invalid_grant` at the same time, look for something like an archived workspace.

If neither fits, the token expired or was already used, the connection ended, or its workspace was archived. In those cases the customer has to link again.